A regional grocery chain wants a sales summary waiting for store managers every morning. The developer runs Claude Managed Agents on the company's own server and currently starts the agent by hand at the end of each day, which fails whenever she is on vacation. She would rather avoid building and babysitting a job runner.

A scheduled deployment fits this need. In self-hosted Claude Managed Agents, a scheduled deployment runs an agent at set times, so recurring work happens without anyone starting it. The self-hosted server starts a new session for each run, which means each night's summary gets a session of its own.

The feature suits two circumstances, and hers matches both: work that repeats, such as a nightly report, and a team that wants agents running on a schedule without maintaining its own scheduler. She creates one as she would on the hosted service, after pointing her client at her server.